# The operational log of a Claude apps gateway

A Claude apps gateway, the service that developers sign in to from Claude Code and Claude Desktop, writes two kinds of output to stderr. Audit events are single-line JSON records of security-relevant activity. The operational log consists of human-readable lines, prefixed `[gateway]`, about boot, warnings and upstream errors. Two environment variables shape the operational log, one for volume and one for format.

## Volume

`CLAUDE_GATEWAY_LOG_LEVEL` takes one of four values: `debug`, `info`, `warn` or `error`. When it is unset, the gateway uses `info`. The level applies only to operational lines, and audit events are emitted whichever value is chosen.

The `debug` level adds detail about identity. At every sign-in and every refresh, the gateway lists the names of the claims that the identity provider placed in the id_token, and leaves their values out. When `userinfo_fallback` supplied claims from the provider's userinfo endpoint, their names are listed too. An administrator can check the `email_claim` and `groups_claim` settings against those names with no PII entering the log.

## Format

Some log collectors determine a line's level by reading a JSON field. For them, `CLAUDE_GATEWAY_LOG_FORMAT=json` turns each operational line into one object with three fields: `severity`, `time` and `message`. The gateway server needs Claude Code v2.1.319 or later for this option.

```json
{"severity":"INFO","time":"2026-11-04T17:03:21.512Z","message":"claude gateway listening on http://0.0.0.0:8080"}
```

The `severity` value is the log level written in capitals, so `info` becomes `INFO`. One level changes its spelling: `warn` appears as `WARNING`. Audit events keep their own shape in this mode. They share stderr with the operational lines, carry `ts` and `evt`, and have no `severity` field.